**`prependPlugins` in Claude Code managed settings**

`prependPlugins` is a Claude Code managed setting that lists an organization's mods to run ahead of users' mods. A mod is a plugin that runs code inside Claude Code, and each event is passed from mod to mod. A prepended mod sees the event before any user's mod does and sees its result after they finish. From that position it can change the event, refuse it, or skip the users' mods. On v2.1.323 or later, an administrator should check that its hooks still reach other mods' controls and drawings: a `ui.focus` hook, for instance, needs a wider matcher to receive other mods' `$.ui.focus` calls.